Before an upcoming meeting, a single page covering recent threads and attached documents can serve as preparation, and the Claude for Outlook add-in produces that brief for the user's next meeting. Scheduling is covered by the same add-in: it looks across attendees for meeting times, and the invite it drafts goes into the native appointment form of Outlook. Pro, Max, Team, and Enterprise plans include Claude for Outlook.